**`client.beta.memoryStores.create` and `list` in the Anthropic TypeScript SDK**

`client.beta.memoryStores` is the beta resource of the Anthropic TypeScript SDK that manages memory stores. Its `create` method sends POST /v1/memory_stores and returns a `BetaManagedAgentsMemoryStore`. Its `list` method sends GET to that same path and returns a `BetaManagedAgentsMemoryStoresPageCursor`. Neither method takes an ID as a positional argument; each receives only an object of request parameters. Below, `client` is the SDK client and `params` stands for those parameters.

```ts
client.beta.memoryStores.create({ ...params }); // -> BetaManagedAgentsMemoryStore
client.beta.memoryStores.list({ ...params });   // -> BetaManagedAgentsMemoryStoresPageCursor
```